**Copying the number 10 between SDKs changes its meaning**

A bare `10` means ten seconds to the Python `EnvironmentWorker` of self-hosted Claude Managed Agents (beta), while the TypeScript worker counts milliseconds and needs `10_000`, and Go expects a duration. The value controls how often memory stores sync. Left alone it is 15 s, and its floor is 5 s. Syncing more often shortens the stale window at the price of extra memory-store requests. The option names are `memory_sync_interval`, `memorySyncIntervalMs` and `MemorySyncInterval`.

```python
memory_sync_interval=10
```
```typescript
memorySyncIntervalMs: 10_000
```
```go
MemorySyncInterval: 10 * time.Second
```